**When a customer asks for a combination the store never listed (commerce-agents)**

A shopper might request a size and color pairing, king in blush for instance, even though no such row appears under the product family. Anthropic's commerce-agents backends guide treats the missing row as the answer: that pairing is not sold. The agent states this plainly and then suggests whichever listed variant comes closest. This follows from the rule for family records, which are products with options, that the variants a backend lists beneath a family are the only ones that exist.